**Q: How do I skip the "which task?" question in Anthropic's initiating-coverage skill?**

A: Name the task in your request. The initiating-coverage skill in anthropics/financial-services, which produces equity research initiation reports in five separate tasks, tells Claude to execute a task immediately when the user specifies it. Its example is:

```
User: "Use initiating-coverage, Task 1 for Tesla"
Response: ✅ Execute Task 1 immediately
```

The question about where to start is for requests that ask for an initiation report or full pipeline without choosing a task. The skill's general rule to verify prerequisites before starting a task still applies. For Task 1, Company Research, the only prerequisite is a company name or ticker, which "Tesla" supplies.